Before approving a new news feed for her research team, a head of equity research asks two plain questions: who produces these stories, and who else relies on them?

For the MT Newswires plugin in the Claude marketplace, the company answers both on its listing. The news served by its MCP server, the component that delivers the plugin's financial news, comes from MT Newswires' own global newsroom. MT Newswires says that newsroom is "trusted by leading banks, brokerages, and data providers."

The statement names three kinds of institution: banks, brokerages and data providers. It is MT Newswires' claim about itself, so the research head can record it as the vendor's description in her review. Her note could read that the content originates in the MT Newswires global newsroom, which the company reports is trusted by those three groups.